People who start setup and find that law school clinics are not their area get a pointer right away to `/legal-builder-hub:related-skills-surfacer`. That referral follows a statement of the intended audience, namely supervising attorneys who are setting up a law school clinic and onboarding students. Both appear in the brief preamble that opens the cold-start-interview skill, the setup interview for the `legal-clinic` plugin in Anthropic's claude-for-legal repository on GitHub.